"AI Fluency for small businesses," offered on Claude Academy, teaches learners to sort repetitive business tasks into good candidates for AI automation and work that should stay human-led. It then has them build a repeatable AI-augmented workflow using Product, Process, and Performance Descriptions. Diligence, one of the four competencies of the 4D Framework alongside Delegation, Description, and Discernment, is planned for at every stage of that workflow.